A PluginVersion in the sample response of List Plugin Versions (Claude Plugins API, for Claude Enterprise organizations without HIPAA readiness enabled) has three nested fields. Entries in `components` have `name`, `description` and `type`, for example `"skill"`. `content_scan` has `status` (for example `"completed"`), `assessment` (for example `"warn"`) and `reason` (for example `"credential_exposure"`). `created_by` has `type` (for example `"user_actor"`), `user_id` and `email_address`. The endpoint's path is `GET /v1/organizations/plugins/{plugin_id}/versions`.